Much of what a crossword-construction helper works out, such as which fills it tried and discarded, sits in Claude's thinking instead of its visible replies. The developer wants a summary with custom wording and worries that the summarizer will never see that reasoning.

On-demand compaction on the Claude API (beta `compact-2026-09-04`, `"compaction": {"type": "summarize"}`) fits. Its summarizer reads the whole conversation, earlier thinking included, whether or not custom `instructions` are supplied. Threshold compaction differs on this point: with custom instructions, on models with preserved thinking, it leaves earlier thinking out.

The helper can send exactly the `messages` of a request it already sent, under the conversation's model, `system`, `tools` and `thinking` settings, and ask in `instructions` for rejected fills to be recorded. Those instructions replace the server's summarization prompt whole, so they must also ask for text only and no tool call.